**Starting a self-hosted session from a script**

To launch a session on a Claude Code self-hosted environment from CI, based on a particular branch, change into a git checkout of the repository and run:

```bash
claude -p "<prompt>" --environment <environment-id> --ref <branch> --output-format json
```

The repository is inferred from the checkout's `origin` remote, and `--ref` can be left off. The process ends before Claude answers, so the reply has to be collected separately. The flag that selects the environment is `--environment`; it and `--ref` need v2.1.224 or newer. Self-hosted environments are a Team and Enterprise public beta.